Install counts, versions, error rates, and the run frequency of each skill and MCP server are available to anyone who has published a plugin in Anthropic's directory for Claude. They appear on the plugin's **Usage** tab at claude.ai/directory/manage. To see a remote MCP server's health and its usage tool by tool, the developer looks at the dashboard that comes with listing the server as an MCP connector.